**Quick one: livestreams and meeting templates for Zoom sub account users. Covered by the master meeting scope?**

Both are covered. The Zoom classic OAuth scope `meeting:master`, which is for viewing and managing a sub account's user meetings, has three livestream APIs in the Zoom plugin's classic-scopes reference in the anthropics/knowledge-work-plugins repository: Get livestream details, Update a livestream, and Update livestream status. For templates it has two: List meeting templates and Create a meeting template from an existing meeting. An app holding this scope can therefore read and change a meeting's livestream, change the stream's status, see the available templates, and turn an existing meeting into a template.